**Pull request description: document the credential for each Claude integration**

**What changed.** This PR adds a credentials page to our internal wiki. It lists five places where our code or tooling calls Claude and records the credential each should use.

**Release-notes job in CI.** Our CI platform has an identity provider, a service that issues the job a signed token stating what it is. CI jobs, servers, and clusters in that position use Workload Identity Federation. The job runs as a service account, a named identity in our organization that isn't a person, and it is scoped to one workspace.

**Legacy reporting server.** Its host has no identity provider, which makes a Developer API key the credential for this machine.

**Vendor tool with a key field.** This also takes a Developer API key, the credential for tools that ask for a key. Reviewers should note that such a key can reach a single workspace or several.

**Search service on Claude in Microsoft Foundry.** It authenticates with Microsoft Foundry's credentials. The same principle of using the cloud platform's own credentials covers Claude Platform on AWS, Claude Models on Google Cloud, and Amazon Bedrock.

**Ticket classifier on Amazon Bedrock.** It calls the `Converse` API, so the page files it under Claude on Amazon Bedrock (`bedrock-runtime`), which also covers `InvokeModel` and SDK clients such as `AnthropicBedrock`. An earlier draft listed it under Claude in Amazon Bedrock (`bedrock-mantle`). That was wrong, since `bedrock-mantle` is for the Messages API at `/anthropic/v1/messages`.